**I assumed listing tasks would give me everything about each one, but the descriptions are missing from my table. Bug?**

It's the expected shape. The `TaskList` tool in the TypeScript Agent SDK returns a snapshot of every task in the current list as a `tasks` array. Each entry has `id`, `subject`, `status`, `blockedBy` and an optional `owner`. Entries don't include `description` or `blocks`; those two appear in the output of `TaskGet`, which returns one task's full record. So a list result can fill columns for subject, status, owner and blockers, while descriptions have to come from elsewhere, such as `TaskGet` output. From Claude Code v2.1.268 (SDK v0.3.268), both tools are default only on Claude Opus 4.7, Claude Sonnet 4.6, Claude Haiku 4.5 and earlier, and are opt-in on other models.